`C0456EFGH` and `T0123ABCD` are examples of the two Slack identifiers that locate a channel under another workspace when that channel is the origin of a Claude Tag setting. The first kind, beginning with `C` or `G`, identifies the channel and is the read-only string `channel_id`. The second, beginning with `T`, identifies the workspace containing the channel and is the read-only string `workspace_id`. In the Anthropic Terraform provider's `anthropic_beta_claude_tag_slack_workspaces` data source, `items.sources.environment_id`, `items.sources.guest_policy` and `items.sources.instructions` each carry the pair in `slack_grid_channel.slack`.